Ravi is choosing a library for an agent that should react when warehouse stock runs low. The inventory system's Model Context Protocol (MCP) server will send those notices by webhook, and his shortlist is fast-agent, mcp-use and Eve.

Such notices use the MCP Events extension (`io.modelcontextprotocol/events`), through which a client subscribes to upstream events and receives them by poll, push or webhook. The community-maintained MCP Extension Support Matrix names the modes for each framework, and a framework supports only the modes named: fast-agent has poll and push, mcp-use has poll and webhook, and Eve has webhook. For webhook delivery, Ravi's candidates are mcp-use and Eve. Had he needed push, fast-agent would be the only one of the three. Most of these implementations predate SEP-3415 reaching Final and track the draft specification.